# Worked example: finding Cowork (local mode) data on a Windows computer

An administrator at a Claude Enterprise organization with the HIPAA configuration applied wants to locate the data that Cowork, running locally in Claude Desktop, has left on one member's Windows computer.

**Step 1: the Claude Desktop data folder.** Most Cowork data lives here, and Windows has two possible paths. The administrator checks each one for `local-agent-mode-sessions`:

```
%APPDATA%\Claude
%LOCALAPPDATA%\Packages\Claude_pzs8sxrjxfjjc\LocalCache\Roaming\Claude
```

The second path belongs to the installer downloaded from Anthropic. On a Mac, the folder would be `~/Library/Application Support/Claude`.

**Step 2: the Cowork files folder.** This separate folder holds artifacts, scheduled tasks, and project files. Its default is `~/Claude`, where `~` stands for `%USERPROFILE%` on Windows. The administrator doesn't rely on the default, since members can change the folder and some computers use `~/Documents/Claude`. Opening **Settings > Cowork** in Claude Desktop and reading the path under **Cowork files** gives the real location.

**Step 3: connected folders.** The member has connected one of their own folders to a task. It contains the member's files, along with any that Claude created or changed there.

**Result.** The HIPAA configuration's automatic cleanup applies to task folders inside `local-agent-mode-sessions`. Claude Desktop doesn't automatically delete the Cowork files folder from step 2 or the connected folder from step 3, so the administrator records both as locations the organization handles itself.